**Managed `PostToolUse` hooks and refused calls (Claude Code 2.1.328)**

Managed `PostToolUse` hooks in Claude Code, Anthropic's agentic coding tool, no longer fire for calls that were refused before they ran. Version 2.1.328 made this change. For those calls the hook produces no log entry, rewrite, block or stop. The `PostToolBatch` hook gets most of these calls, but they are not marked as refused there.